MCP elicitation, the ability of a Model Context Protocol (MCP) server to pause a call and ask for user input, reached different plans at different stages. When Anthropic's Claude changelog declared it generally available in Claude and Claude Code on Pro, Max, and Ultra plans, the feature was still rolling out to Team and Enterprise organizations. In both cases it works with MCP servers that support it.